**When our mobile redirect link for Sign in with Claude lands in the phone's browser, I figured the server could redeem the code as a courtesy so the user isn't stuck. Good idea?**

Don't redeem it. A mobile app can receive the Sign in with Claude (beta) callback at its own HTTPS redirect URI that opens the app, and the app is where that callback belongs, because the sign-in has to complete on the device that started it.

Whenever that URI opens in a browser instead of the app, the server at the URI has two jobs: discard the one-time code and redirect to an error page. The redirect also keeps the code from staying in the address bar.